**The Five Areas of an Eval Health Audit**

Choosing between two prompts, models or configurations on Claude Platform often rests on an eval: a set of cases, scaffolding that runs them, and a grader that scores the outputs. The comparison is only as good as that instrument. When the eval is broken, its numbers still look confident while pointing the wrong way, so its soundness is checked first.

The audit divides into five areas, each with a guiding question.

| Area | Question |
|---|---|
| Task design | Are the cases right? |
| Harness design | Is the scaffolding right? |
| Metrics hygiene | Are cost and latency measured correctly? |
| Grader design | Is the scoring right? |
| Detecting the change | Is there enough signal for the decision at hand? |

Task design concerns the cases themselves. It examines what each case asks, what counts as a correct response, and whether the set taken as a whole can tell apart the systems under comparison. The last point is a property of the collection and cannot be judged from any single case.

Two working rules apply across all five areas. The first is about evidence: every check is answered from the eval's real code, config and data. A README describes the eval, and the audit looks past that description to the files that execute.

The second is about order. Before going deep into any area, the auditor runs the eval end-to-end on a handful of cases, or locates a recent results file. A surprising number of debates about eval quality turn out to concern code that does not currently run, and a small trial run exposes that before time is spent on the five areas.